**How do I serve the MCP Inspector UI over HTTPS? And if my cert path is wrong, will it quietly drop back to HTTP?**

Give the MCP Inspector's web backend both a key and a certificate. `INSPECTOR_TLS_KEY_PATH` points to the PEM private key, and `INSPECTOR_TLS_CERT_PATH` points to the PEM certificate or chain for that key:

```bash
INSPECTOR_TLS_KEY_PATH=./key.pem INSPECTOR_TLS_CERT_PATH=./cert.pem mcp-inspector --web
```

There is no silent downgrade to `http`. Startup fails with an error if only one of the two variables is set, if a file is unreadable, or if the key and certificate are not a usable pair. A blank value counts as unset, so leaving one variable blank while setting the other is also a startup error. TLS applies to the UI listener only, while the sandbox and app-origin listeners remain on `http`.